# A pairing session on gateway URLs for self-hosted Claude Managed Agents

*Two engineers are pointing a self-hosted Claude Managed Agents server at their model gateway, with `inference.provider: gateway`.*

**Noor:** I set `inference.gateway.url`. Is that enough for the gateway block?

**Tomás:** Two more are required. `inference.gateway.format` names the request format that the gateway accepts, and `inference.gateway.model_map` pairs each model ID that agents can name with the ID that the gateway expects. None of the three has a default, and other providers don't use them.

**Noor:** Our gateway takes `bedrock-invoke`. How does the model ID reach the URL?

**Tomás:** Write `{model}` where it belongs, as in this block:

```yaml
inference:
  gateway:
    url: https://gateway.example.com/model/{model}/invoke
    format: bedrock-invoke
    streaming: true
```

**Noor:** Why spell out `streaming`?

**Tomás:** Only `anthropic-messages` has it on by default. For `bedrock-invoke` and `vertex-raw-predict` it starts as `false`, so you set it to `true` when replies should arrive as the model produces them. Its variable is `CMA_INFERENCE__GATEWAY__STREAMING`.

**Noor:** Does the streamed call use the same address?

**Tomás:** Nearly. For `bedrock-invoke`, the server appends `-with-response-stream` to the URL that you configured, so ours would end in `/invoke-with-response-stream`.

**Noor:** And if we move to `vertex-raw-predict` later?

**Tomás:** `{model}` is still the placeholder, but the ending is fixed: the URL must finish with `/{model}:rawPredict`. For a streamed call, the server swaps `:rawPredict` for `:streamRawPredict`.

**Noor:** So with streaming on, I would type `:streamRawPredict` myself?

**Tomás:** No. Leave `:rawPredict` in `inference.gateway.url`, and the server makes the substitution.